Delegates in Claude Enterprise get their permission to run smart reports through group membership that is set up automatically. Saving the first delegate creates a group and a custom role assigned to it, and every added person joins that group. The role holds the "Smart Reports delegated admin" permission, and Anthropic recommends against changing these roles by hand. Both the group and the role are named "Smart Reports delegates".